**I'm new to Claude and built a plugin my whole company could use. Is there a way to put it where everyone can find it, or can only Owners add plugins?**

Members can do it too. On Claude Team and Enterprise plans, open your plugin's page and select **Publish to org** to publish it to your organization's library.

What happens next is up to your organization's Owners, who decide whether publishing is allowed and whether each request waits for approval. They set this with **Publishing** under **Policy** in **Organization settings**. With **Requires review**, nothing reaches other members until a reviewer approves. With **Open**, you publish without review, although where the organization scans what members publish, the plugin goes live after the security scan passes. With **Off**, **Publish to org** doesn't appear.